Some tools are meant to be invoked from code that runs in the code execution sandbox, not by Claude directly. In the Claude API, the way to guide Claude toward that pattern of programmatic tool calling is to list a code execution caller on the tool's definition and leave `"direct"` out. Simply omitting the property has the opposite result, since direct calling is the default. The definition needs an explicit array, written as `"allowed_callers": ["code_execution_20260120"]`.